**The Custom member role**

Custom is a member role in Claude Enterprise organizations that carries no default capabilities or permissions. A member set to Custom gets access entirely from the custom roles assigned to the groups they belong to, where a group is a collection of members such as a team. The User, Admin, and Owner roles work differently, since each of them includes built-in permissions.